**Q: We deploy Claude Code managed settings from more than one place. How do I get them combined, and what controls restrictions that an IDE passes in?**

Combining is the job of `managedSourcesBehavior`. This setting composes every managed source that your organization deploys, instead of using the highest-priority one alone.

Restrictions from a host are handled by another key, `parentSettingsBehavior`. When you deploy managed settings, it either applies or drops the restrictions that an SDK or IDE host passes to Claude Code.

Both keys work only in managed settings. They can't be set from the user file `~/.claude/settings.json`, the project file `.claude/settings.json`, or the local file `.claude/settings.local.json`.